"Learn to work agentically" is the part of AI Fluency for Scientists (beta), on Claude Academy, that teaches handing a whole workflow over to an AI and knowing whether the result can be trusted. The course's reasoning is that a chat user directs every step, so the AI saves time only while the user is there. Learners come away with a tested skill that does part of their work the way they would, plus an agent that reports on their field every week.